**Which Claude models are consuming an organization's tokens?**

A per-model breakdown of Claude API usage takes two steps. The request asks for results separated by model, and the code that handles the response reads each result's `model` field to learn which model the counts belong to. The request side is `"group_by[]": ["model"]` in the query parameters of `usage_report/messages`, the Messages Usage API in Anthropic's Admin API. In Python, the Claude Cookbook reads the name from the parsed JSON `response` with a fallback of `"Unknown"`:

```python
for bucket in response.get("data", []):
    for result in bucket.get("results", []):
        model = result.get("model", "Unknown")
```